`product_surface` names the Claude product that a Compliance API remote session was created from. Current values on `GET /v1/compliance/apps/sessions/remote` are `cowork_remote` (Cowork sessions started on claude.ai web or mobile), `claude_tag` (Claude Tag sessions started in Slack), `claude_in_slack_legacy` (the earlier Claude in Slack app) and `claude_projects` (sessions of a project whose `is_coordinated` is true). The field is null for sessions created before it was recorded, for surfaces that do not stamp it and for unrecognized tag values. More values will appear, so treat an unrecognized one as an unclassified surface, not an error.